**Reorganizing Anthropic Terraform configuration without archiving anything**

*We're cleaning up a messy repo that uses the Anthropic Terraform provider. Some resources are getting new addresses, and a few we'd like Terraform to forget about while they keep existing. I'm nervous about archiving something by accident. What should I use?*

There's a tool for each of those concerns. When a resource's address changes, record the change with a `moved` block. When you want Terraform to stop managing a resource without archiving it, use a `removed` block that contains this setting:

```hcl
lifecycle { destroy = false }
```

As a guard against a mistaken plan, add the following to any resource that must never be archived by one:

```hcl
lifecycle { prevent_destroy = true }
```

The first `lifecycle` setting belongs in the `removed` block, and the second belongs in the resource you're protecting.